At a fintech startup on Claude Enterprise, an engineer exports claude.ai chats and notices a gap: an analyst remembers Claude creating an artifact in a conversation, yet no message in the export lists it.

The item may be a code artifact, a kind of artifact whose ID starts with `cart_`. The Compliance API's Get chat messages endpoint lists versioned documents in each message's `artifacts` array, but code artifacts are not included there.

A separate Compliance API endpoint, List code artifacts, returns them. It has a limit that affects the export's design: it does not identify the chat that each code artifact came from. The engineer should add a second step that calls List code artifacts, and store the results as their own collection, since that listing gives no link back to a conversation. An empty or `null` `artifacts` array does not prove that Claude created no artifact in the chat.